The managed `env` block in Claude Code v2.1.223 or later merges variable by variable across admin-controlled sources instead of coming whole from the selected one. An entry in endpoint-managed settings, meaning those deployed to the device through MDM or a managed settings file, takes effect whenever the server-managed configuration leaves that variable unset. It also takes effect while a cached server value for the variable is withheld pending server confirmation. Two groups stay outside this merge: the telemetry variables, which move as a unit, and routing variables paired with a credential key.